**Prompt improver in the Claude Console**

The prompt improver is a tool in the Claude Console. One thing it does is take a prompt that was first written for a different AI model and adapt it automatically. That makes it useful to a developer whose product has been powered by another large language model (LLM) and who is now switching to Claude: the existing prompts can be run through the prompt improver in the Claude Console to alter them for Claude.